# Design note: how new plugin code reaches a device running Claude Desktop on 3P

Plugins can carry hooks and MCP servers, so a plugin update in Claude Desktop on third-party (3P) can change what runs on a device. This note covers two automatic routes.

## Route 1: Claude Code in local Code sessions (7.37095.0 or later)

For a marketplace with auto-update on, Claude Code makes these requests:

- It fetches each marketplace from that marketplace's own host, using the user's Git credentials.
- It fetches a plugin's files from another host when the marketplace names one.
- It fetches Anthropic's official marketplace from `downloads.claude.ai`, and from GitHub if that request fails.
- It reads Anthropic's list of plugins from `api.anthropic.com`.

These requests happen outside the sandbox, which means `allowedEgressHosts` places no limit on them. The design shouldn't assume that the official marketplace is absent, either. Claude Desktop doesn't add Anthropic's marketplaces on a third-party install, yet Claude Code adds the official one when a user first launches it in a terminal on the device.

After an update, the new hooks and MCP servers are running by the start of the next Code session at the latest, and Claude Code installs any missing plugins that the new version depends on. When a marketplace stops listing a plugin, it can have Claude Code uninstall it, which deletes the plugin's saved options and data folder.

## Route 2: Claude Desktop's Sync automatically switch (20.12914.0 or later)

Marketplaces that users add outside **Code** have a **Sync automatically** switch. The window that adds a marketplace has it on by default, while marketplaces added before the update have it off. With the switch on, Claude Desktop updates the plugins after every launch and then roughly daily, without asking. Such an update can bring new hooks and programs.